A university administrator is rolling Claude out to the library staff, the research office and the IT help desk. He knows what each team should be able to use but isn't sure in what order to set things up, and he doesn't want to configure several hundred people one at a time.

On Claude Enterprise plans, custom roles (sets of permissions that grant or restrict features) work alongside groups. The typical workflow has three steps:

1. Create the custom roles in Organization settings > Roles.
2. Assign the roles to groups.
3. Set the members' roles to "Custom."

After the third step, each member's access is governed entirely by the custom roles assigned to their groups. Skipping it leaves the setup without effect, since members with the User, Admin or Owner role get their permissions from those roles directly.